**Q: Which beta header do I add to the Anthropic client in Python so I can manage skills? I assumed the Skills API was still in beta.**

No header is needed for `client.skills` on Anthropic Python SDK 2.x. According to the Claude Cookbook notebook "Building Custom Skills for Claude" (published October 15, 2025), the Skills API is generally available in that SDK version, so you create the client with just your key:

```python
import os
from anthropic import Anthropic

API_KEY = os.getenv("ANTHROPIC_API_KEY")
client = Anthropic(api_key=API_KEY)

skills_response = client.skills.list(source="custom")
```

This applies to skill management through `client.skills`, such as creating, listing and deleting skills. When that notebook uses a custom skill in a message, it calls `client.beta.messages.create` with a `container` parameter.